The docx-js.md tutorial in the docx skill of Anthropic's Resume Generator demo lists three professional font combinations for Word documents. Arial for both headers and body is described as the most universally supported, clean and professional. Times New Roman headers with Arial body text give classic serif headers over a modern sans-serif body. Georgia headers with Verdana body text are described as optimized for screen reading, with elegant contrast.